Twelve Claude model IDs share support for one client-side technique. Three are Opus models (`claude-opus-5`, `claude-opus-5-5`, `claude-opus-5-6`), two are Sonnet (`claude-sonnet-5-5`, `claude-sonnet-5-6`), and one is Haiku (`claude-haiku-5-5`). The other six are `claude-mythos-5`, `claude-mythos-5-1`, `claude-mythos-5-2`, `claude-fable-5`, `claude-fable-5-1` and `claude-fable-5-2`. The technique consists of detecting `stop_reason: "refusal"` in application code, sending the request to a second model, and keeping the conversation there. Claude Platform calls it retrying a refused request on another model.